In the Claude Tag API (beta, Claude Enterprise organizations only), a Bundle's `instructions` field holds text for Claude that belongs to the Bundle itself. A Bundle is a named set of access, such as connectors, repositories and plugins, that gets attached to Slack channels or workspaces. Its instructions are kept apart from the instructions that a channel or workspace has of its own. There is one text per Bundle, and each place where the Bundle is attached shares it.